**How to Build a Pointwise Claude Judge for Meeting Summaries**

Suppose a new Claude app summarizes meeting notes, and no earlier version exists to compare against. A summary has no single correct text, yet its quality criteria are clear. That situation fits a model-graded pointwise rubric: a second Claude call reads the notes, one summary and a rubric, and returns a score with a brief explanation. The result is an absolute number for each case instead of a win rate.

**1. Phrase the rubric as checkable claims.** "The response cites at least one source from the context" can be verified by a judge. "Rate helpfulness 1-5" is a vague scale and should be avoided. The same advice covers a rubric handed to a pairwise judge, which compares two outputs.

**2. Choose the judge model.** Use `claude-haiku-5-5` when the eval must be cheap and quick enough for every PR, `claude-sonnet-5-6` for a balance, and `claude-opus-5-6` when the criteria are nuanced enough that a weaker judge would miss the point. Avoid the exact model that writes the summaries.

**3. Request structured outputs.** Supply a JSON schema through `output_config.format` on the Claude API judge call. A prompt saying "respond with only JSON" fails often enough to matter, because unescaped quotes in the explanation break the parse. A Python schema for the verdict could look like this:

```python
verdict_schema = {
    "type": "object",
    "properties": {
        "score": {"type": "number"},
        "explanation": {"type": "string"},
    },
    "required": ["score", "explanation"],
}
```

**4. Check why the call stopped.** The schema makes parsing deterministic when `stop_reason` is `end_turn`, so confirm that value before parsing:

```python
import json

def read_verdict(stop_reason, text):
    if stop_reason != "end_turn":
        return None
    return json.loads(text)
```